Before recommending a tool to his analysts, Tomasz, who heads a small research team, wants an inventory of what comes in the package. He is looking at Model Builder, a plugin in the Claude marketplace for financial modelling in Excel.

Model Builder includes six skills. `3-statement-model` fills out templates for the income statement, balance sheet and cash flow statement. `audit-xls` checks spreadsheets for errors. `comps-analysis` builds comparable company analyses. `dcf-model` creates discounted cash flow models for equity valuation. `lbo-model` completes leveraged buyout templates in Excel. `xlsx-author` writes a .xlsx file to disk when no Office app is open.

Listed apart from those six is a component named `model-builder`, which builds models live in Excel from a ticker and a set of assumptions. Tomasz can match each of his team's tasks to one of these seven names.